**Claude Tag billing: channels and direct messages**

Claude Tag bills usage according to where in Slack you reach Claude. Tagging Claude in a channel is billed to your organization. Direct messages with Claude are billed to the person's own Claude account instead. Claude Tag is the integration that lets a team work with @Claude inside Slack, and it is available in beta on Team and Enterprise plans.